`unset`, `COMPOSE_FILE`, and `COMPOSE_PROJECT_NAME` prepare the terminal for Compose commands in a self-hosted Claude Managed Agents upgrade:

```bash
unset ANTHROPIC_BASE_URL ANTHROPIC_API_KEY ANTHROPIC_AUTH_TOKEN
export COMPOSE_FILE=docker-compose.yml:docker-compose.egress.yml
```

Skipping the `unset` line lets Compose pass those values to your server, which uses them for model calls. `COMPOSE_FILE`, shown with an example value, matters if the stack uses extra Compose files, and it lists every file, including `docker-compose.yml` and any `docker-compose.override.yml`. Export `COMPOSE_PROJECT_NAME` if the stack has a custom project name.